A Cowork user who wants financial data and analytics from LSEG or S&P Global available directly in Cowork does not need a different marketplace. The public GitHub repository for the financial services plugins, at `https://github.com/anthropics/financial-services`, carries more than the core plugin and its workflow add-ons. It also contains plugins that partners built, namely the partner-built plugins from LSEG and S&P Global.